The Connectors Directory is where organizations can submit their Model Context Protocol (MCP) servers for broader availability in Claude. An MCP server exposes tools, resources, and prompts, and people who add it to Claude see it as a connector. Submitting to the Connectors Directory has requirements, which an organization should review before sending in its connector.